Just before closing her terminal, an engineer installing a ski-wax manufacturer's supplier-email agent wonders whether anything in this shell session must be saved somewhere else.

One value must. The self-hosted Claude Managed Agents server encrypts the credentials that it stores, and a restored database needs the key that did the encrypting. During the Kubernetes install, that key is generated and placed in the Secret `cma-server-keys` in the namespace `cma-server`, next to `CMA_SERVER__API_KEY`:

```bash
ENCRYPTION_KEY=$(openssl rand -base64 32)
kubectl -n cma-server create secret generic cma-server-keys --from-env-file=/dev/stdin <<EOF
CMA_SERVER__API_KEY=$(openssl rand -hex 32)
CMA_STORE__CREDENTIALS_ENCRYPTION_KEY=$ENCRYPTION_KEY
EOF
echo "$ENCRYPTION_KEY"
```

The last line prints the encryption key, and she keeps a copy of it outside the cluster. The two values are generated differently: `-base64 32` for `CMA_STORE__CREDENTIALS_ENCRYPTION_KEY` and `-hex 32` for `CMA_SERVER__API_KEY`.